**Q: A colleague told me Haiku gets special handling in the "Picking the Right Model" workshop's parameter sweep. Is that true?**

Your colleague is right. According to the sweep guide in the workshop's eval-audit-and-sweep skill, as of early 2026 `claude-haiku-4-5` did not accept adaptive thinking, so its "thinking on" configuration used a fixed budget instead:

```json
{"type": "enabled", "budget_tokens": 4096}
```

The guide called this the one place `budget_tokens` was still required. `claude-haiku-4-5` also had no effort parameter. Effort went only to `claude-sonnet-4-6` and `claude-opus-4-7`, sent as top-level `output_config: {"effort": ...}`. A `max` effort level existed too, but it was model-specific, available then on Opus 4.6 only, so the guide left it out of the grid unless the user asked for it.